**Q: Our Zoom chatbot has to run in more than one runtime. If a sample comes in several programming languages, can I count on every version having the same features?**

No. The Team Chat sample comparison in the partner-built Zoom plugin, found in Anthropic's knowledge-work-plugins GitHub repository, warns that feature coverage in a multi-language sample often drifts between languages. The multi-language sample is still the shape the comparison recommends when you need parity across runtimes. Its stated value is in comparing auth and verification patterns from one language to another. Given the drift, check that the version in each language you plan to use covers the features you need.